"How would an automated scanner know which problems are important to us?" asks Mei, a backend developer at an online retailer. She has worked on the same codebase for six years and knows things about it that an outsider would not.

For Claude Security, Anthropic's answer in its October 21, 2026 changelog entry is that the team contributes that knowledge: "The context your team adds helps it decide what matters." Mei and her colleagues add context, and Claude Security draws on it in judging importance. The statement appears in the announcement of the continuous-scanning version, which follows repositories as the code changes and stays on each finding (a reported issue) until it is fixed. That version was announced as a public beta for Claude Enterprise customers.